**No answer from your gateway or API in Claude Tag**

A request that Claude reports as failed may have been received by your service anyway, so inspect your logs before asking for another attempt at any call that changes data. This caution applies when Claude called a gateway or API over a Claude Tag federated connection and heard nothing valid back, whether from a failure to connect, a closed connection, or a timeout. Claude reports that situation as HTTP 502 with the reason `upstream request failed`.